**"pure virtual method called"**

"pure virtual method called" is an error that can occur in a Zoom Video SDK for Linux application. The Zoom plugin, a partner-built Claude plugin in Anthropic's knowledge-work-plugins repository, lists it under compiler errors in its build-errors guide and names the cause as missing `IZoomVideoSDKDelegate` method implementations. The plugin's fix is to implement all of the delegate methods, and empty stubs are acceptable.